**What categories does the data plugin's /explore-data command sort my columns into?**

In anthropics/knowledge-work-plugins, the /explore-data skill has Claude place each column in one of seven categories:

- **Identifier**: unique keys, foreign keys and entity IDs.
- **Dimension**: categorical attributes for grouping or filtering, such as status, type, region or category.
- **Metric**: quantitative values for measurement, such as revenue, count, duration or score.
- **Temporal**: dates and timestamps, like `created_at`, `updated_at` or `event_date`.
- **Text**: free-form fields such as a description, notes or a name.
- **Boolean**: true/false flags.
- **Structural**: JSON, arrays and nested structures.

This classification belongs to the step of understanding a dataset's structure, which comes before the profile is generated.